`ticket-triage` is one of the five skills in Anthropic's Customer Support plugin, which is designed primarily for Cowork and also works in Claude Code. The skill covers four topics: a category taxonomy for classifying tickets, a priority framework with levels P1-P4, routing rules that say where a ticket goes, and duplicate detection.